**New here. I signed in with the default scopes and Terraform can read our agents, yet any change gets refused. What am I missing?**

Most likely a role. On the Claude API, a login used by the Anthropic Terraform provider carries your own role. Creating, changing or destroying Claude Managed Agents agents, deployments, vaults, vault credentials or environments (the provider's `beta_` types for these call beta APIs) takes a developer role or higher.

You can hold that role at the organization level, or in the workspace your login acts in. At the workspace level, Workspace Limited Developer is sufficient as well. Lower roles, such as user or billing, produce exactly your symptom: reads succeed, while the API rejects the changes.